Picture an organization with two Azure subscriptions that both call Claude through Microsoft Foundry, where Anthropic has enabled zero data retention for only the first. Calls under the second subscription aren't covered. Having ZDR on the organization's Claude Console organization wouldn't change that outcome. On Foundry, the default state of legacy zero data retention (Legacy ZDR) is off, and only Anthropic enabling it for that specific subscription switches it on.